Tomás builds mobile apps at a logistics company and has become the unofficial Claude Code person on his floor. Colleagues stop by his desk with questions, and he answers each one from scratch. He keeps a messy notes file of links and tips to paste into chat, yet only two teammates have picked the tool up, and he would like that number to rise.

His three problems match the three subjects of the Claude Code Champion kit, a playbook for engineers advocating Claude Code internally. It covers what to share, which speaks to his notes file. It covers how to answer questions, which speaks to the desk visits. And it covers how to grow adoption on your team, which is the result he is after. Tomás can find the kit at https://claude.dev/champion-kit/.